Suppose someone may have read files on the VM that runs Claude Code's self-hosted Agent Proxy, reached its Kubernetes Secrets, or used its cloud identity. Swapping the Agent Proxy key alone doesn't address this, because anything that proxy held or observed now counts as compromised. The old proxy has to be cut off first, credentials rotated second, and a fresh proxy built third. That sequence is the response to an exposed Agent Proxy machine, and it applies whenever the exposure may go beyond the key.